Kofi is prototyping a study aid on Google Cloud. His wish list has grown: students upload photos of diagrams, answers should point back to the textbook passage, hard problems deserve more careful reasoning, and the same long chapter gets sent with every request. He has been hunting for each item separately.

All four topics sit together in the "Features of Claude" module of the Claude Academy course "Claude with Google Cloud's Vertex AI". It has one lesson each on extended thinking, image support and citations. Prompt caching gets three lessons: "Prompt caching", "Rules of prompt caching" and "Prompt caching in action".

Kofi can match the photos to image support, the textbook references to citations, the hard problems to extended thinking and the repeated chapter to prompt caching, including its rules.